A successful tool call is no proof that a memory store has been updated. In a self-hosted Claude Managed Agents session (beta), the new content sits on the sandbox's local disk until the worker's next sync uploads it; SDK workers also upload once the session becomes idle. Kill the worker during that gap, rather than stopping it, and the content is gone. The same happens to changes still waiting when the final sync, which can take as long as 60 seconds, is over. This applies to memory changes made with the `write` and `edit` tools.